The operations head of an online ticket seller hears that the rewrite will be compared with how the old system behaves. He asks whether that means test orders hitting the live site and the payment provider.

In the Code Modernization plugin for Claude Code, these reference results are called baselines, and its README says they come from the legacy code running locally or against a test environment the user named. Production or third-party services, new accounts and real data are off limits unless the approved plan names them. He controls that by reading the brief, the phase-by-phase plan, before approving it.

Two further habits apply. A token that appears in a recorded response is replaced before anything is saved, and every command stops the servers it started.